Two questions come up when a Claude beta Messages API request runs a server-side tool use loop: how large the context window is, and how tokens built up from turn to turn. Both are answered by the usage entries that record model sampling iterations, such as the loop's turns. Reading across them shows the token accumulation, and the final one is the basis for calculating context window size. They are the entries in `usage.iterations` whose type is `message`.

```
type: "message"
```